**Q: I've worked with Zoho Desk for years. What calls does the review-reputation skill in Anthropic's Small Business plugin make against it, and are there gotchas?**

It uses three calls. First comes `getTickets` for the reporting window, with `receivedInDays` set to 30 or 90 to match that window and results sorted by `recentThread`. Next, `getThreads` runs on the tickets whose subject reads as a complaint, to capture the customer's verbatim wording. The third, `getTicketsMetrics`, supplies the open, overdue and on-hold counts for the report header. The skill notes one gotcha: `getTickets` rejects an `include` parameter, so extra fields have to be requested with `fields` instead.